Anthropic's 2026 Agentic Coding Trends Report describes an "onboarding revolution." It says that in 2025 the traditional timeline for onboarding to a new codebase or project began to collapse from weeks to hours. For 2026, Anthropic anticipates that organizations will learn how to use this capability to its fullest. The report expects the result to change how companies think about talent deployment and project resourcing.